# Worked example: fact-checking ten claims with fan-out and a skeptic

A draft investor update contains 10 claims, and each must be traced to one of four source files. A Claude Code dynamic workflow, a JavaScript script that Claude writes to coordinate subagents, handles this with a pattern called fan-out plus adversarial verification.

**Extract.** One `agent(prompt, options)` call reads the draft and lists the claims as structured output.

**Verify in parallel.** The script fans out to one verifier per claim. Every `agent()` call starts a subagent in a clean context that sees its prompt string and nothing more. The `schema` option forces a structured verdict (confirmed, contradicted, or unverifiable), and other options can set a label, a phase, or a model. Batching the verifiers with `parallel([...])` runs them concurrently, and because that primitive is a barrier, the script advances only after all of them finish.

**Challenge.** A plain JavaScript filter selects the confirmed verdicts. Logic of this kind, including merging, deduplication, and loops, is exact, takes effect instantly, and uses zero tokens. A skeptic agent re-reads the citation behind each confirmation and tries to refute it. The skeptic pass follows the verifiers because the control flow puts it there, so it does not rely on Claude remembering an instruction to double-check.

**Compile.** A final agent writes a table of verdicts and evidence, plus a list of required fixes.

These four steps apply wherever claims must be compared with sources, including reports, marketing copy, and documentation. Content migrations, triage queues, and tasks that rank many things by judgment can use the same structure.